Wen's agent reviews long construction contracts, and he wants most of the context window free for the documents. Letting tool definitions take up nearly a tenth of it before on-demand loading begins feels too generous, but small projects should still get their few tools at the start.

The Claude Agent SDK accepts a custom percentage through `ENABLE_TOOL_SEARCH=auto:N`. Plain `auto` loads definitions upfront until the ones that tool search (on-demand tool loading) can defer reach 10% of the context window. The `auto:N` form behaves the same way with N as the threshold. With `auto:5`, tool search activates when deferrable definitions reach 5%, and lower values activate it sooner.

Wen sets it in the Python SDK:

```python
options = ClaudeAgentOptions(
    env={"ENABLE_TOOL_SEARCH": "auto:5"},
)
```

As with `auto`, tool search can stay on in the same conversation once it has activated.